Suppose an organization script calls an Admin API route on Claude Platform on AWS that concerns neither workspaces, external keys, telemetry destinations nor the Usage and Cost Analytics API. The call is denied, since those four groups are the only Admin API routes the platform makes available. The rule extends beyond administration: the platform lists its available routes in tables that pair each one with an IAM action, and any public API route missing from them is denied by the Claude Platform on AWS gateway.